`AccountRootAdministersTheKey` and `S3InventoryEncryptsReportsWithTheKey` are the two policy statements on the KMS key of an Enterprise Frontier Safeguards (EFS) storage stack, a `SYMMETRIC_DEFAULT`, `ENCRYPT_DECRYPT` key with rotation enabled. The first gives the account root `kms:*`. The second lets `s3.amazonaws.com` call `kms:GenerateDataKey` for this account and bucket only, so S3 Inventory can encrypt reports. Weigh one risk before sharing the account: anyone in it who can create IAM roles, or has wide S3 and KMS rights, can read transcripts, review files and file metadata, delete files and cut off Anthropic's access.